**I'm new to all this and my manager wants our people working alongside Claude agents. Should we wait until we can roll it out company-wide, or is there an easier way in?**

Slack Chief Product Officer Jaime DeLanghe's advice for building an effective human-agent team, one where people and AI agents share the work, was to start soon but start small. Her suggested first step has three parts: bring a group of people into a shared channel with Claude, give them the same set of resources, and let them work.

On growth beyond that first group, Anthropic's article "Turning conversation into knowledge: how Slack builds human-agent teams," which reports her advice, says that if Slack's experience is any guide, what the group builds will spread on its own.